**Printing Claude API call spans to the console from C#**

A developer who wants to watch Anthropic C# SDK calls appear as OpenTelemetry spans in the terminal needs a registered tracer provider, the object that collects spans and hands them to an exporter. The setup starts from `Sdk.CreateTracerProviderBuilder()`, uses the console exporter for output, and is followed by an ordinary `AnthropicClient`:

```csharp
using var tracerProvider = Sdk.CreateTracerProviderBuilder()
    .AddSource("com.anthropic.sdk.csharp*")
    .AddConsoleExporter()
    .Build();

AnthropicClient client = new();
```

The line that subscribes the provider to the SDK's spans is `AddSource("com.anthropic.sdk.csharp*")`, including the trailing asterisk.